A locksmith dispatch service accepts a partner key in `X-Partner-Key` and a separate token in `Authorization`. The developer's plan is to store only the partner key and let Claude write the `Authorization` header itself on each call.

That plan fails with Claude Tag, whose API is in beta for Claude Enterprise organizations only. When Claude's request matches a Bundle credential of type `bearer`, `basic`, `gcp_service_account_key` or `oauth2_jwt_bearer`, Claude Tag removes any `Authorization` header that Claude sent. It does so even if the credential uses a different header, as this one does. A `bearer` credential takes a list of headers, so both values can be stored together:

```json
{
  "type": "bearer",
  "headers": [
    {"name": "X-Partner-Key", "value": "YOUR_KEY"},
    {"name": "Authorization", "value": "Bearer YOUR_TOKEN"}
  ]
}
```